`tabledata.list` is the BigQuery REST method that reads a table's rows in storage order with no query cost. Its path, using `{p}`, `{d}` and `{t}` for project, dataset and table, is:

```
GET /projects/{p}/datasets/{d}/tables/{t}/data
```

It accepts `maxResults`, `pageToken`, `startIndex` and `selectedFields`. The bigquery-api skill's endpoint reference in anthropics/claude-tag-plugins adds one restriction: a call uses `pageToken` or `startIndex`, not both.